A regional sales rep asks for a loud, joke-filled email for a trade show, while his company's written style rules call for a calm and measured manner. He wants to know whether the request is refused, obeyed or handled some other way.

The brand-voice-enforcement skill in Tribe AI's Brand Voice plugin for Claude Cowork has a procedure for requests that conflict with brand guidelines. It tells Claude to explain the conflict clearly, provide a recommendation, and offer three options:

- Follow the guidelines strictly.
- Adapt them for context.
- Override them.

The skill's default is to adapt the guidelines and explain the tradeoff. For the rep, the default would be an email adapted to the trade show, accompanied by an account of the tradeoff involved. Strict adherence and override remain on offer as the other two options if he prefers either.